**Q: How does `rfq-to-quote` locate our plant's profile and rates before it starts?**

The `rfq-to-quote` skill in Claude for Manufacturing tells Claude to find the plant setup first, by running this command:

```
python3 -I <this skill's folder>/../../shared/scripts/plant_setup.py find
```

The command is run from the task's own folder, and the skill says never to `cd` into the plugin. Claude is then to do the `setup_page_first` step, read the profile at `profile_path`, and read any rate at `rates_path`, following `../../shared/replies.md`.